**What SECRETS.local.md contains**

`SECRETS.local.md` is the credential inventory that the code-modernization plugin's modernize-assess command has Claude write when credentials are found in a legacy system. For each credential it records a masked preview, the `file:line` location, the type, what the credential grants, a guess at whether it is for production or test, and rotation advice. Raw values are left out by default. A raw-value column is added only when the command runs with the `--show-secrets` flag, and that column appears in this one file alone.